`AnthropicAwsClient` is the C# client class for Claude Platform on AWS, the service through which Anthropic offers the Claude Developer Platform on AWS infrastructure. It ships in the `Anthropic.Aws` package, installed with `dotnet add package Anthropic.Aws`. Once created, it accepts bare model IDs such as `claude-opus-5-6`.

```csharp
var client = new AnthropicAwsClient();
```